**Locating the failed run's error for a paused deployment**

The error of a failed run is nested two levels below a deployment's pause reason in the beta Anthropic Terraform provider. Reading it from the `anthropic_beta_deployments` data source means passing through the word `error` twice. The outer `error` is an attribute of `paused_reason`, next to `manual`; the inner one holds the failed run's error and lists the specific types, such as `skill_not_found_error`. The path to those types is:

```
items.paused_reason.error.error
```